# How to handle an eager first customer while EFS setup is still under way

Suppose your company runs on Claude Models on Google Cloud (Anthropic managed) and plans to offer Enterprise Frontier Safeguards (EFS) to its customers. One customer wants to use its own bucket and key, and its engineer offers to create both this week. The order below keeps the work in sequence, and it holds on Claude Platform on AWS as well.

1. **Ask the customer to create nothing yet.** On these platforms, the steps for a customer's own bucket and key come from your Anthropic account team, and you request them before the customer creates anything.

2. **Have an admin accept the EFS terms.** The admin visits the Claude Console's Grants or Programs page (`https://platform.claude.com/settings/grants`) and clicks **Open Verification Portal**. From there, the admin follows the acceptance steps for Claude Models on Google Cloud (Anthropic managed). A company on Claude Platform on AWS follows that platform's acceptance steps in their place.

3. **Write to the account team.** With the terms accepted, ask for the remaining setup steps for your organization. Ask too for the steps that cover the customer's bucket and key.

4. **Wait for confirmation.** The account team needs to confirm that your organization can offer EFS to your customers. Begin the remaining setup steps only after you have that confirmation, even if the steps reach you earlier.

5. **Return to the customer.** When you hold the bucket and key steps from the account team, work from them with the customer's engineer.

A short reply to the customer might read: "Thanks for offering to move quickly. Please wait on the bucket and the key. We're getting the steps from our Anthropic account team first and will pass them along."